**Moving quickly through a long agent view list**

With many background sessions on screen in Claude Code's agent view, two tasks come up: locating a session by its name and hopping from one group header to the next. Claude Code v2.1.288 gave each a shortcut. Group-to-group movement went to `Alt+↑` / `Alt+↓`, and name search went to `Ctrl+F`. If those combinations don't suit you, they are rebindable, as is `Ctrl+R`. Shortcuts may change while agent view is in research preview.